**"How our partners are putting Opus to work for cybersecurity"**

"How our partners are putting Opus to work for cybersecurity" is an Anthropic article dated May 21, 2026. It named Wiz, Palo Alto Networks, and Accenture as examples of companies using Claude Opus for security work. According to Anthropic, these companies were using Claude Opus to find and fix vulnerabilities faster and to deploy AI defense at scale.